Who issues the credential for reporting spend by the tags on claude.ai projects? The primary owner of the Claude Enterprise organization does, and the same person switches on the Analytics API. A key belonging to a parent organization can't be used for this beta Usage and Cost Analytics API report. Anyone working through an SDK or the `ant` CLI should be on its latest version. The credential itself is an Analytics API key that carries the `read:analytics` scope.